A ferry operator's old script for summarizing passenger feedback in bulk names Claude Sonnet 4. The developer finds the model in a price list with the word "retired" beside it and cannot tell whether it is gone everywhere.

In the Message Batches API price table, "retired" means that a model may still be available on other cloud platforms. Four models have the label, each with its own exception:

- Claude Opus 4.1: retired, except on Claude Models on Google Cloud (Google managed) and Bedrock
- Claude Opus 4: retired, except on Claude Models on Google Cloud (Google managed)
- Claude Sonnet 4.5: retired, except on Amazon Bedrock (bedrock-runtime)
- Claude Sonnet 4: retired, except on Claude Models on Google Cloud (Google managed)

All active models support the Message Batches API, so the script can move to one such as `claude-sonnet-5-6`, priced at $1 input and $5 output per million tokens in batches.